**Why Claude Code may use an API key instead of a logged-in subscription**

A person can be signed in to Claude Code with a subscription and still find that an API key is handling authentication. This is not a bug. Claude Code ranks API keys supplied through the environment above authenticated subscriptions, an intentional rule that lets each user pick an authentication method. The setting that triggers the behavior is the environment variable named `ANTHROPIC_API_KEY`.